**Enterprise Admin Console: organization design systems**

The Enterprise Admin Console sets which plugins Claude Desktop on third-party (3P) treats as design systems, the brand files Claude follows in designs and decks. An admin takes three steps:

1. Under **Organization settings > Desktop 3P > Plugins**, add the marketplace and enter the full 40-character commit in **Ref**.
2. Under **Organization settings > Desktop 3P > Capabilities**, list the plugins in the **Design systems** row, each as `plugin@marketplace`.
3. Click **Save changes**.

Users see the new list after they restart Claude Desktop.